Three environments on Kubernetes host the agents of a solar-panel installer, each with its own sandbox values file. Before rolling back self-hosted Claude Managed Agents, the operator wants the roof-layout drafts in quiet sessions to survive, and wants to be able to restore today's retention periods afterward.

The feature to switch off is idle cleanup, which deletes `/workspace` files from sessions that have been idle for a set time. On Kubernetes, `dispatcher.retentionDays` in the sandbox values files controls it. The operator does two things in order:

1. Opens the new release's sandbox values files and writes down every `dispatcher.retentionDays` value found there.
2. Changes `dispatcher.retentionDays` to `0` in each file that sets it, among both the old and the new files.

Covering both sets keeps cleanup off whichever release ends up starting. The recorded values are what the operator puts back when cleanup is turned on again.